Ninety days of cover is the ceiling that decides whether a reorder gets rounded up or down to a full pack. In a worked example, 38 filters on hand plus 240 ordered make 278 units, about 68 days at the 28-day rate of 4.1 per day, so rounding up to 6 cases of 40 is fine. Had the result exceeded 90 days, the order would drop to 5 cases and the line would state why. This pack-size rule is an instruction to Claude in the inventory-planner skill of Anthropic's small-business plugin.